The Epiq Access plugin for Claude can look up projects, workspaces, applications, reports and dashboards on the Epiq Access platform. Its Claude marketplace listing pairs each use with a sample prompt. Active projects and their key details are identified with a question like "What's the project number for the Henderson matter?" Available workspaces and applications come from "What apps do I have access to?" To discover reports and open dashboards, a user can say "Show me my dashboards."